**The dynamic workflows option: who it is for and what it requires**

In Claude Managed Agents, which is in beta, dynamic workflows are the option for a job that fans out or calls for a team of agents. The job's pieces are worked through in phases by many agents. That design has a direct consequence for spending: every agent taking part in a run uses tokens, so a session that uses dynamic workflows needs a budget. A Managed Agents budget amount is expressed in cents, which means "500" stands for $5.